**Q: My user submitted their identity check, yet their Claude API user profile says `restricted`, not `pending`. How is that status decided?**

`enforcement_status` comes from the first of these rules that applies:

1. `banned` while any open action is a `ban`.
2. `pending` while a restriction that an identity check can clear is open, the end user has submitted that check, Anthropic's review has not ended, and no open action's `reason` is `account_compromise`.
3. `restricted` while any action is open.
4. `unrestricted` while none is.

So one `pending` condition is unmet. Look in `enforcement_actions` for an `account_compromise` reason, for example, or consider that the review may have ended with an action still open. Both fields are absent under `user-profiles-2026-09-04` and earlier beta headers.